**The deliberate limits of the On-Call Kit**

Anthropic's On-Call Kit (anthropics/oncall-kit) lets Claude diagnose incidents in a Slack channel, and much of its design consists of things it declines to do.

The first limit applies before setup. The kit has no install-time triggers. In a fresh clone without `STACK.md`, Claude's first session consists of an introduction, an outline of the five setup phases and an offer to begin; running, probing or connecting anything requires the user's explicit yes.

A second limit is the ban on auto-mitigation. The agent has read-only access to each monitored system, and no allowlist exists that could be widened. It produces only messages, log entries, the opt-in weather report page, proposed PRs and pages. Proposing is fully in scope, so a diagnosis can end with a paste-ready flag-ramp plan or an opened revert PR. Executing either one is a human act. Once the human acts, Claude verifies the result by watching the metric return to baseline at each ramp step. Automated mitigation, if wanted, is built outside the kit as its own system, with its own review and named owner.

Third, the kit is not an incident-management framework. Severity levels, incident command and stakeholder communications stay with the team's existing process, which the policy file `ONCALL.md` links to. The kit never runs an incident or talks to stakeholders beyond the channel.

Two further limits concern where knowledge is stored. Vendor bindings belong in `STACK.md`, so a skill (a markdown instruction file for one job) that names a specific tool is a bug. Channel memory, the facts Claude keeps between conversations in a channel, goes unreviewed. Load-bearing material such as criteria, routing and lessons therefore lives in git, and files outrank channel memory in every case.